A QA analyst at an e-learning company has been asked to confirm that the new automated reviewer works, and she needs to know what a correct run looks like on a pull request. The team's workflow uses Claude Code Action, a Claude Code action for GitHub pull requests and issues, with `track_progress: true`, the setting that enables tracking comments. The solutions guide, `docs/solutions.md` in anthropics/claude-code-action, gives the expected output in four steps:

1. Claude creates a tracking comment reading "Claude Code is reviewing this pull request..."
2. It updates that comment with progress checkboxes as it works.
3. It posts detailed review feedback with inline annotations.
4. It updates the tracking comment to "Completed" when done.

She can open a test pull request and check each step in order, from the first comment through to the "Completed" status.